Old and new Admin API keys overlap during a replacement on Claude Platform. An Admin API key is the credential for APIs that manage and report on an organization, such as the Admin API. You create the new one while the old one still exists. Deletion of the old key waits for two things: the program has been switched to the new key, and you have checked that its calls succeed.